Seven hours of autonomous work, in one run, was what Claude Code took to implement a specific activation vector extraction method inside a codebase of 12.5 million lines spread across multiple programming languages. That codebase was the open-source library vLLM. The engineer who set the task wrote no code during that time and offered only occasional guidance. He was Kenta Naruse, a Machine Learning Engineer at Rakuten, and Anthropic's Rakuten case study recounts his test.